**Q: I'm new to security. I assumed the threats a company like Stairwell worries about are the same common malware that everyone gets hit with. Is that right?**

No. Anthropic's case study on Stairwell, a cybersecurity company that uses Claude, describes a new breed of cyber threats. Common malware is easily detected by traditional security tools, but attackers now create custom attacks that target specific companies. Ben Smith, VP of Engineering at Stairwell, gave the example of a bank: "If you're a bank, it's worth an attacker's time to make special malware just for you." According to the case study, this targeted approach overwhelms traditional security defenses, and security teams need tools that can both detect sophisticated attacks and help them understand complex threats in real time.